**Q: What is Pelanor, and what does it do with Claude?**

Pelanor is a small software company based in Europe. It makes an AI-powered FinOps platform, meaning software for understanding and managing cloud costs, and it accesses Claude through Anthropic's Claude Platform. According to Anthropic's customer case study on Pelanor, the product helps enterprises instantly understand their cloud spending through real-time natural language conversations instead of manual analysis. A user asks a question about spending in ordinary language and gets the answer in a conversation, without working through billing data by hand.